**Renaming or recoloring a Workspace**

The color that represents a Workspace in the Anthropic Console is written as a `#` followed by exactly six hex digits, in upper or lower case, for seven characters at most. A three-digit shorthand such as `#FFF` does not fit the required pattern `^#[0-9A-Fa-f]{6}$`. A Workspace's name can't be empty and can run up to 255 characters. These two values go in `display_color` and `name` in the body of Update Workspace, `POST /v1/organizations/workspaces/{workspace_id}`, part of the Claude API's beta organization API.

```json
{ "display_color": "#ffaa00", "name": "Staging" }
```